**Q: Our internal notes list a Claude Code error, "Remote Control isn't available for your organization due to its compliance policy". Nobody seems to see it anymore. What happened to it?**

The wording changed. Before Claude Code v2.1.267, that was the text shown to organizations with the HIPAA configuration applied. From that version on, the same case shows "Remote Control is disabled by your organization's policy", without telling the user to contact the organization admin. For your notes: Remote Control is off by default under the HIPAA configuration, and an Owner can turn it on once the unified HIPAA configuration is applied. To confirm the case, a user runs `/status` and looks for `HIPAA` on the `Organization configuration` line.